Hana writes a tool that solves tournament scheduling puzzles with Claude Sonnet 4.5 on Amazon Bedrock. She knows she must give the model an allowance for reasoning, and she is tempted to set 500 tokens to keep the bill low.

That figure is below the minimum. Claude Sonnet 4.5, like the other Claude 4.5 models and earlier ones, uses manual extended thinking, where `budget_tokens` controls how many tokens Claude can spend on reasoning before its final response. The minimum is 1024 tokens.

```python
thinking_budget = 1024

additional_model_fields["thinking"] = {
    "type": "enabled",
    "budget_tokens": thinking_budget
}
```

Complex problems might need more than the minimum, so Hana should use her evaluations to find the right budget for her use case, remembering that all thinking tokens are paid for. This Python configuration is deprecated on Claude Opus 4.6 and Claude Sonnet 4.6 and rejected by Claude Opus 4.7 and later models.